**`artifactRead` on `WebFetchOutput` (TypeScript Agent SDK)**

`artifactRead` is an optional object in `WebFetchOutput`, the result of the `WebFetch` tool in the TypeScript Agent SDK. It is Claude Code's own record of an artifact read, and it is present only when Claude fetched an artifact that the session can publish to. When a session resumes, Claude Code reads the record back so that a later publish builds on the right version. Your application code doesn't need to act on it.